**Q: Python SDK. Need the Claude Code prompt plus my project's CLAUDE.md. How?**

Pass both settings through `ClaudeAgentOptions` in the Python Claude Agent SDK. Import `query` and `ClaudeAgentOptions` from `claude_agent_sdk`, select the `claude_code` preset (Claude Code's coding-agent system prompt) as `system_prompt`, and list `"project"` in `setting_sources` so that the project's CLAUDE.md conventions load. Then read the stream with `async for`:

```python
import asyncio

from claude_agent_sdk import query, ClaudeAgentOptions


async def main():
    async for message in query(
        prompt="Add a new React component for user profiles",
        options=ClaudeAgentOptions(
            system_prompt={"type": "preset", "preset": "claude_code"},
            setting_sources=["project"],
        ),
    ):
        print(message)


asyncio.run(main())
```

Claude then works with the coding-agent prompt and your project guidelines together. The `"project"` source reads `CLAUDE.md` or `.claude/CLAUDE.md` from the working directory.